Before enforcing new sign-off rules on a repository used by thirty developers, staff engineer Oluwaseun wants a rehearsal. He has been running the draft rules in his head against last week's pull requests and doesn't trust the result.

Claude Approvals, the Claude Ship check in public beta on Team and Enterprise plans, offers that rehearsal as observe mode. A policy file in the repository, `.claude/approvals.yml`, is what starts Claude Approvals. Starting in observe mode is the recommended path: the **Claude Approvals** check reports what the policy would decide on GitHub pull requests, and it normally doesn't block merges.

The trial isn't free, because observe mode is billed. It also affects Code Review: with the file on the default branch, automatic reviews normally stop on a pull request unless a matching rule names the `claude/code_review` classifier.